Once caching has been measured and the sweep over model, effort and thinking has shown which configurations (settings of those three) do best for a Claude API workload, other latency changes remain untested. Each remaining change gets a single measurement. Several of them are then enabled at the same time on top of the leading configurations. A measured latency search calls such a jointly enabled set a combination.